In Claude Managed Agents (beta), `workflow_run.status_running` says that a workflow run is running. The session's stream carries it when the agent has dynamic workflows on, and it includes `workflow_run_id`. It is sent at the start of the run, and that start can come a while after `workflow_run.created`. It is sent again when a run that paused at the session's budget resumes. Two cases differ: resuming after an interrupt might not produce it, and a run that begins idle might receive `workflow_run.status_idle` before it.